Two engineers at a chess-lesson platform each got the AWS region wrong while creating S3 buckets for Claude data, and they saw different failures. Both are expected with the Terraform setup for Enterprise Frontier Safeguards (EFS) on Claude Platform.

The first kind shows up during the apply. Terraform stops when `AWS_REGION` or the AWS profile sets a region other than the `region` variable, and also when the region is outside the standard `aws` partition, meaning GovCloud (US), China or another separate part of AWS.

The second kind shows up afterwards. A bucket located anywhere but the region entered in the Claude Console fails the Console's "Test setup" check.

Taking the region from the Console's command and using it for both `AWS_REGION` and `-var "region=..."` avoids both. Without a Console command, use us-east-1, which Anthropic recommends.